An application role set up only to call models on Claude Platform on AWS may turn out to see the organization's usage and cost data, every user profile in the account, and each agent and environment. When the Compliance API is on, it can read the organization's Activity Feed too. That visibility comes from the `Get*` and `List*` read wildcards, which managed IAM policies such as `AnthropicInferenceAccess` include.